AI Server is the website hosting that belongs to Opus Growth, whose plugin in the Claude marketplace manages ad accounts by chat and also hosts and manages AI Server websites. The listing states that AI Server is not a third-party host. Opus Growth itself runs the servers and the DNS.